Downtime with no usable reason code is reported ahead of the code ranking in the morning-plant-pulse skill: the number of uncoded events out of all events is stated first as a separate finding, because `Other` and blank never enter that ranking. Stops still in progress add one event and no minutes. Ordering is done both by minutes and by events, in the pattern 1, 2, 2, 4. Anthropic's Claude for Manufacturing plugin keeps these rankings as `by_asset` and `by_code` under `downtime` in `pulse_model.json`, and requires both every time.